Cloning a repository and calling GitHub MCP tools are authenticated separately in Claude Managed Agents. Pushing a branch with git relies on a Personal Access Token, while opening the pull request through the MCP `create_pull_request` tool relies on an OAuth credential kept in a vault. A session that does both needs both credentials, because the git token is not MCP authentication. On `client.beta.sessions.create`, the git token is the `authorization_token` field of the `github_repository` entry in `resources`, and the vault is attached through `vault_ids`.